# Walkthrough: a ticket-triage assistant where people pause between turns

A support team runs a small triage assistant on the Claude API with the Python SDK. Staff sometimes step away in the middle of a conversation. Four levers apply without lowering quality.

**Caching comes first.** Prompt caching bills repeated context at the cache-read price. Anthropic measured an 83% to 86% cut on a small triage agent and a reduction by a factor of 4.8 to 7.2 on a research agent, with faster responses. The team inspects `usage` to see whether caching is engaged:

```python
import anthropic

client = anthropic.Anthropic()
response = client.messages.create(
    model="claude-opus-5-5",
    max_tokens=1024,
    messages=[{"role": "user", "content": "Hello, Claude"}],
)
usage = response.usage
print(usage.input_tokens, usage.cache_creation_input_tokens, usage.cache_read_input_tokens)
```

In an agent loop, cache reads should make up most of the input tokens.

**Next, count the pauses.** A cache write costs 1.25x the input price at the 5-minute default and 2x at the 1-hour duration. In Anthropic's tests, the default cost 54% more when 1 turn in 10 followed a pause, and the two durations cost about the same at 1 in 20. On earlier models the 1-hour cache stayed warm after a pause. If the logs show 1 in 10, the team picks 1 hour.

**Then trim.** Removing unneeded input took another 21% to 26% off the triage agent's bill with neutral latency. Tool search, which defers tool definitions, saved 45% with 500 definitions attached and 20% when deferring a GitHub MCP server's toolset. It costs no quality for tools the task never needs.

**Finally, revise the prompt.** Auditing prompts against the current model saved 14% on both upgrades tested, and asking for shorter answers saved about 13% through 39% fewer output tokens. Both ran faster with no quality loss.